A supply chain analyst at a furniture maker spends much of her day moving between an AI assistant and her company's business system, copying figures from one window to the other. She wants to know whether the two can be linked so that Claude can work with the system directly.

Her company runs on Infor, and the Claude marketplace has a listing for that case: the Infor plugin, found at claude.com/marketplace/plugins/infor. The plugin connects Claude to Infor CloudSuites. The listing says the connection starts with Infor M3, so the analyst should first confirm that M3 is the Infor product her team uses. If it is, the listing page has an "Add to Claude" link, which opens in a new tab.